**Q: Is there a separate form or agreement to sign before our Claude Team plan's API credits get switched on?**

The act of linking is how you accept the program terms. On claude.ai, a Team plan's Primary Owner or Owner goes to **Organization settings > Billing**. Max and Ultra subscribers use **Settings > Billing**. That page has an **API credits** section, where you select the Claude Console organization that should receive the credits. You need the Admin or Billing role in that organization.

Choose carefully before you link. You can't change the linked organization yourself afterward, and switching it means contacting support.